**Two colleagues gave me opposite advice on trimming Claude costs: one says try other models early, the other says leave the model alone until the end. Who's right?**

Both can be, and the deciding question is whether your app has an eval that measures quality.

With an eval, test models early. You can detect that a stronger Claude model at a lower effort setting is actually the cheaper configuration, so walking through model × effort combinations belongs near the start of the search, after checking cache health and auditing the prompt.

Without an eval, you have no way to see that result or to catch a quality loss. A model swap then becomes the riskiest change you can make, so it goes last, behind caching, input trim, agent-loop hygiene, output, batch and effort.